**I've got my Claude citations and know which page each one refers to. How do I mark the passages in yellow and save a copy of the PDF?**

PyMuPDF, a third-party Python library imported as `fitz`, can search a page for the quoted text and annotate each match. The Claude API supplies that text in the citation's `cited_text` field. In this code, `citation` is one PDF citation and `page_num` is the 0-based index of a cited page:

```python
import fitz  # PyMuPDF

doc = fitz.open(pdf_path)
page = doc[page_num]
text_to_find = citation.cited_text.replace("\u0002", "")
text_instances = page.search_for(text_to_find.strip())
for inst in text_instances:
    highlight = page.add_highlight_annot(inst)
    highlight.set_colors({"stroke": (1, 1, 0)})  # Yellow highlight
    highlight.update()

doc.save(output_pdf_path)
doc.close()
```

The `(1, 1, 0)` stroke color is yellow. Saving to `output_pdf_path` creates the annotated PDF as a new file. The search can return no matches, in which case nothing is highlighted.